**Briefing: what the MacCoss Lab built for Skyline with Claude Code**

*Who is reporting.* The results below come from Brendan MacLean, principal developer of the Skyline protein analysis software at the University of Washington. He is a Claude Developer Ambassador, and his group, the MacCoss Lab, belongs to Anthropic's Claude for Open Source program.

*A stalled feature completed.* Skyline's Files View panel is an interface that lists all document-related files, monitors the file system and supports drag-and-drop organization. It had been a year-long project, and it sat unfinished after the developer who owned it left. MacLean picked it up with Claude Code and it was done two weeks later, with Claude as co-author of all final commits. "Prior efforts left in that shape have typically ended up being discarded," he says. Rotation is frequent in an academic lab, where graduate students finish degrees, postdocs move on and interns leave at the end of summer.

*Tutorial images.* Reproducing screenshots for Skyline's 2,000+ tutorial images became fully automated and nearly 100% reproducible. The lab extended the system with Claude Code to add diff-only views and pixel change amplification. Claude also wrote an MCP server in C#, an integration that lets it "see" those diffs.

*How the team's work changed.* At the time of Anthropic's article on the lab, MacLean's developers were barely writing code themselves and were largely instructing Claude Code. One of them, previously skeptical of agentic coding tools, built and shipped a new plotting extension and credited Claude Code for it. The extension is a mobilogram pane, which visualizes ion mobility data. MacLean's observation of the group was: "I am seeing almost everyone taking on fun new features that they might have felt too buried in other work to attempt."